A crossword publisher's clue-editing agent worked until the team attached a store of house-style notes. Their launcher script starts one container per job and passes along only a hand-picked list of variables. Now every job dies, and the container log reads `the work item carried no sessions token`.

In a Claude Managed Agents (beta) self-hosted environment, each work item for a session with memory stores needs a per-session `secret`. The SDK worker's `handle_item()` (`handleItem()` in TypeScript, `HandleItem()` in Go) falls back to the `ANTHROPIC_WORK_SECRET` environment variable for it. If the spawn script doesn't forward that variable into the sandbox, the secret never reaches the worker, which logs this line (`ErrSessionMemoryNoToken` in Go) and fails the work item.

Adding `ANTHROPIC_WORK_SECRET` to the forwarded variables is the fix. The same message can also mean that memory on self-hosted environments isn't enabled for the organization.